**Q: When I run `/write-spec`, each requirement is just a one-line description with a priority label, right?**

No, the skill asks for more than that. In Anthropic's product-management plugin, the `write-spec` skill tells Claude to do four things for every requirement in a product requirements document (PRD). It should write a clear, unambiguous description of the expected behavior. It should include acceptance criteria, written as a checklist or in Given/When/Then format. It should note any technical considerations or constraints. Finally, it should flag dependencies on other teams or systems. These four apply to each requirement, whether it is Must-Have (P0), Nice-to-Have (P1) or a Future Consideration (P2).